**Q: Batch size cap and turnaround for Anthropic's Message Batches API at launch?**

In Anthropic's October 8, 2024 announcement, a developer could send up to 10,000 queries in a single batch through the Message Batches API, Anthropic's interface for processing large groups of Claude queries asynchronously. Each batch was processed within 24 hours, and Anthropic noted that batches would often finish much quicker than that. The 24-hour figure was therefore the outer limit on processing time. Both numbers describe the API as announced on that date, when it was released in public beta.